Until now, Kwame's analytics startup has handled outages by answering questions in its Discord community. A prospective enterprise customer wants reliability promises that he has no way of measuring. Anthropic's Founder's Playbook for AI-native startups advises Scale-stage founders in this position to give Claude Code two jobs. The first is to audit and harden the codebase against the specific reliability and security standards that enterprise contracts require. The second is to build the technical support infrastructure that Discord-based community support never had to provide: logging, monitoring, incident response tooling, and an observability layer. The playbook describes that last layer as what makes SLAs (service level agreements) actually enforceable. Kwame can run this work in parallel with using Claude to draft the written documentation that buyers expect.